### Enforced dollars or advisory tokens?

*Picking between the two "budget" features on Claude Platform. What is the deciding factor?*

Check two things: who enforces the limit, and what unit it counts.

- **Session budget (Claude Managed Agents, beta):** a hard cap in US dollars on a single session, written in cents, so `"500"` means $5. The platform enforces it. A request already in flight when the cap is crossed still completes, so the final cost can land a fraction past the budget.
- **Task budget (Messages API):** a token-denominated, advisory figure. The model uses it to self-regulate inside one agentic loop.

Choose the session budget when a Managed Agents session must stop at a dollar amount. Choose the task budget when you're on the Messages API, where session budgets aren't available.